**Q: How long is the advanced MCP course on Claude Academy? Do I get anything for finishing it?**

Set aside 1.5 hours. The Claude Academy course "Model Context Protocol: Advanced topics" consists of 11 lessons and 1 quiz, and it awards a completion badge. In that time it deals with advanced features of the Model Context Protocol (MCP), namely sampling, notifications, and roots, and then with how messages travel between MCP clients and servers over the STDIO and StreamableHTTP transports. Its closing section carries the title "Assessment and next steps."